**Q: What's a `drun_` ID? One showed up in our Claude Managed Agents logs, and I figured those only exist for cron firings that succeeded.**

It identifies a `deployment_run` record, and the coverage is wider than you assumed. A scheduled deployment runs an agent on a cron schedule, and Managed Agents (beta) writes one run record for each attempt to trigger it. Scheduled and manual triggers both count, and so do attempts that fail.

Each record carries one of two things. A successful attempt holds the `session_id` of the session it created. A failed one holds an `error.type`, for example `vault_not_found_error` or `session_rate_limited_error`. To see which case yours is, fetch it:

```
GET /v1/deployment_runs/{deployment_run_id}
```